A controller at a manufacturing firm is nervous. A colleague wants to let an AI assistant look at the company's consolidated books, and he pictures a budget line overwritten or a forecast row deleted by mistake just before the board pack goes out. The Datarails FinanceOS connector for Claude is read-only. Its marketplace listing states that "it never creates, modifies, or deletes financial data in Datarails." Through it, Claude can fetch, aggregate, filter and profile the finance tables, but it has no way to change them. The tool names on the listing fit this: they begin with get_, list_, profile_ or start_, and the start_ tools begin aggregations or distinct-value lookups. Any correction to the numbers still has to be made outside the connector.